**`usage.iterations` in batched advisor requests**

`usage.iterations`, the array that breaks a Claude API response's token usage into executor and advisor iterations, is reported per item in batch processing. Batches support the beta advisor tool (`advisor_20260301`), so each request can let an executor model consult a higher-intelligence advisor model. Within an item's array, entries of type `"advisor_message"` are billed at the advisor model's rates and entries of type `"message"` at the executor model's rates.